**Keeping permitted network addresses in step**

When his company opens or closes an office, a network administrator has to bring the list of permitted addresses for its Anthropic organization up to date. He wants a script to do it. He is also asked to script the handling of Connectors and the requests for them.

Version 2.18.0 of Anthropic's `ant` command-line tool, released on 2026-12-09, covered both jobs. It added support for reading and replacing the IP allowlist. Since those are the two operations it named, his script can read the current list, build the complete new one and then replace it.

For the second job, the release added three resources to the Admin API: Connectors, Connector Requests and Connector Request Blocks. It also made one authentication change: the CLI began saving the account ID with the login.